"Systems around us," rather than future colleagues or competitors, is how Rakuten sees AI agents, according to an executive there. As of July 2026 he was looking into whether agents could align people and keep the nuance that usually gets lost between team members, agents that "coordinate or organize, more like a manager." The executive was Yusuke Kaji, Rakuten's General Manager of AI for Business, speaking in an Anthropic article on Claude Fable 5.